New to administering Claude for a nonprofit on a Team plan, Lucia gets two requests in one morning. A fundraiser asks her to review the team's connectors and desktop extensions. A developer says Claude's shell commands in Cowork can't install packages. She opens the page with the domain lists and finds controls for only the second request.

The two jobs live on separate pages. On Team and Enterprise plans, an admin manages connectors and desktop extensions in **Organization settings > Connectors**. Network access for Cowork shell commands is set in **Organization settings > Capabilities**, through **Allow network egress**, **Domain allowlist** and **Additional allowed domains**.

Lucia handles the fundraiser's request under **Connectors**. For the developer she turns on **Allow network egress** and sets **Domain allowlist** to **Package managers only**. Adding domains under **Capabilities** doesn't change what desktop extensions or connectors can reach, with plugin-added servers a possible exception.